To make tools easier for Claude to find, a car rental developer has been pasting each tool's argument list into its description. The descriptions are now long and repetitive.

The copying is unnecessary with the Claude API's tool search tool, which lets Claude 4.5 and later models load tools on demand. Both variants, `tool_search_tool_regex_20251119` and `tool_search_tool_bm25_20251119`, search four things: tool names, tool descriptions, argument names, and argument descriptions.

```json
{
  "name": "add_extras",
  "description": "Add options to a booking",
  "input_schema": {
    "type": "object",
    "properties": {
      "child_seats": { "type": "string", "description": "Number of booster seats" }
    },
    "required": ["child_seats"]
  },
  "defer_loading": true
}
```

Here `child_seats` and "booster" are already searchable, although neither appears in the tool's name or top-level description. The regex pattern `booster` would match this tool through its argument description.